The measured search's report, written after many latency changes to a Claude API workload have been weighed on an eval, follows the standard latency report skeleton and fills two of its parts in a set way. Under its results it shows every configuration, either plotted or tabulated. A configuration is one combination of model, effort and thinking. For what was tried, the report uses the options table, which has one row for each lever (candidate change) the search looked at.